**Worked example: a short reply limit meets a hard question on the Claude API**

A trivia app uses adaptive thinking, in which Claude reasons when a request calls for it, and sets `max_tokens` for two-sentence answers. One logic puzzle comes back with `stop_reason` equal to `max_tokens` and no answer text.

**Where the tokens went.** The screen is nearly blank, yet the output token count is high. Output tokens include all of the thinking, whereas a response displays a summary or nothing. `usage.output_tokens_details.thinking_tokens` shows the portion spent on reasoning.

**Attempt 1: resend the history as it stands.** It now ends with an assistant message whose last block is thinking, and the API answers with a 400 `invalid_request_error`:

```text
messages.{i}: The final block in an assistant message cannot be `thinking`.
```

**Attempt 2: move that block into a new `user` message.** Another 400 follows: "thinking blocks may only be in `assistant` messages". The block has to return to the assistant message it came from.

**Attempt 3: cap the reasoning with `budget_tokens`.** Adaptive thinking accepts no token budget, so the result is the 400 `thinking.adaptive.budget_tokens: Extra inputs are not permitted`. The developer removes the field, since effort is the control to set.

**What succeeds.** Either of two repairs clears the first error. The app can leave the assistant message intact and place a `user` message after it, or it can delete the cut-off message and repeat the request with a higher `max_tokens`. The puzzle needed the reasoning, so the developer takes the second option.